Daisuke leads an engineering team at a Kobe startup that uses Anthropic's services. He has to submit the monthly invoice as an expense, and he does not know how the 10% tax on it should be handled in the company's accounts. His first idea is to ask Anthropic.

The right contact depends on the nature of the question. The charge is Japan's consumption tax (JCT), which Anthropic applies to all invoices for Japanese customers from April 1, 2026. For questions about consumption tax treatment, Anthropic directs customers to their own company's tax officer or accountant. Daisuke should pass the invoice to the startup's accountant and ask there how the JCT is to be treated, including whether the company, if it is subject to consumption tax, can receive an input tax credit.